**Running one session without the agent's pin**

A single Claude Managed Agents session can run unpinned even though its agent is pinned to a geography such as `"us"`. Supplying replacement model settings at session creation, with no geography in them, clears the pin for that session only. The same thing happens by accident when the geography is simply forgotten, so a session that should stay pinned must restate the value, which is then applied. The mechanism is the per-session `model` override: it replaces the whole `model` object, `inference_geo` included.